**Editor types in CKEditor 5: which ones can the Claude plugin help me choose between?**

Five editor types are on the list: Classic, Decoupled, Inline, Balloon and multi-root. Choosing among them is one step in the setup workflow that the CKEditor plugin from the Claude marketplace guides for CKEditor 5, the rich-text editor. The other steps include picking an install method (npm, CDN or ZIP), wiring up framework wrappers, configuring plugins and toolbar items, loading CSS and setting a license key for the free or premium edition.